The Fastmail MCP server in the Claude marketplace has six calendar tools among its 24:

```
list_calendars
search_events
compose_event
create_event
rsvp_event
delete_event
```

The server is for Fastmail customers and accounts. It is based on MCP, an open standard, not tied to any one AI provider, for how AI clients talk to external data and tools.